**Adding another MCP tunnel install with Helm without disturbing the first**

*We have a working Claude Enterprise MCP tunnel stack named `mcp-tunnel`, and I'm adding `mcp-tunnel-3`. Is changing the release name enough? I was going to run everything from the same folder.*

It takes more than the release name. Use `mcp-tunnel-3` for both the Helm release and the Kubernetes namespace. The Secret that holds the certificates takes that same name, so look for it as `mcp-tunnel-3` in later commands.

Skip the shared folder, too. Create a new directory and work there, so that the existing install keeps its own `values.yaml` and `rendered.yaml` files.